The Model Context Protocol (MCP) can enable Claude Code to generate an entire web app using a Figma design. MCP is an open-source standard for connecting AI applications to external systems. In this use, Claude Code is the AI application, the Figma design is the external material it works from, and the web app is the result.